The settings screen of a novel-outlining app has a dropdown of Claude models and a new toggle labelled "continue long replies". The developer wants the toggle enabled only for models where it works.

Behind the toggle is Resumable Messages, a beta feature of Claude Platform with the beta header `resumption-2026-10-08`. Fourteen models support it:

| Family | Model IDs |
| --- | --- |
| Opus | `claude-opus-4-8`, `claude-opus-5`, `claude-opus-5-5`, `claude-opus-5-6` |
| Sonnet | `claude-sonnet-5`, `claude-sonnet-5-5`, `claude-sonnet-5-6` |
| Haiku | `claude-haiku-5-5` |
| Fable | `claude-fable-5`, `claude-fable-5-1`, `claude-fable-5-2` |
| Mythos | `claude-mythos-5`, `claude-mythos-5-1`, `claude-mythos-5-2` |

An exact-match allowlist of these IDs suits the toggle better than matching on a family name. For instance, `claude-haiku-5-5` is the only Haiku model listed, and `claude-opus-4-8` is the only one with a version 4 number.